Outside any beta, a developer whose tool schema changes during a live Claude Fable 5.2 conversation has two choices that keep earlier reasoning valid under preserved thinking: resend the original bytes until the conversation ends, living with an outdated definition, or publish the new text under a different tool name. Rebuilding the definition in place would invalidate the `thinking` blocks that follow. A third path on the Claude API delivers the updated definition through a `tool_addition`, and it requires the `inline-tools-2026-09-15` beta.